**Checklist: switching the default workspace in Linked billing (beta)**

A Linked billing app's default workspace hosts requests made with customers' own access tokens. Switch it in this order:

1. Make the operator service account (the account that bills customers) a member of the new workspace.
2. On the **Client authentication** tab, click **Change workspace**, select it, and click **Save**.
3. Wait a few minutes. Until `auth.claude.com` has the change, refreshed tokens can still run in the earlier workspace.
4. Refresh OAuth tokens for every customer with a refresh token.
5. Have the others approve again with the same scope.
6. Archive the earlier workspace if it's unneeded.